A ticket at an online tutoring startup reads "use Claude through AWS." One engineer assumes this means Amazon Bedrock, another has been reading about Claude Platform on AWS, and the two keep disagreeing about model names and which features they will get. They are describing two different services.

Amazon Bedrock is partner-operated: AWS runs the service. Its release schedules vary, it offers a subset of features, and its model IDs carry an `anthropic.` prefix.

Claude Platform on AWS is operated by Anthropic and reached through AWS infrastructure. Its API surface matches the first-party Claude API with same-day parity, apart from some per-feature exceptions, and its model IDs are bare strings such as `claude-opus-5-6`.

The tutoring ticket needs to name one of the two services, because the model ID format and the available features both follow from that choice.